Glob and Grep, Claude Code's tools for searching file names and file contents, go through permission checks in a fixed order. Claude Code decides permission for the call first and only afterwards checks whether the search path exists. A `path` that is missing and lies outside the working directories still gets the read-permission check. A permission prompt for a path therefore doesn't mean that the path exists.